**Tracing three seed documents into the privacy-legal profile**

The `cold-start-interview` skill of the `privacy-legal` plugin in Anthropic's `claude-for-legal` repository reads three seed documents: the privacy policy, the data processing agreement (DPA) template, and one reference privacy impact assessment (PIA). Each feeds part of the practice profile, whose headings are Who we are, Who's using this, Available integrations, DPA playbook, Privacy policy commitments, PIA house style, DSAR process (for data subject access requests), Escalation, Seed documents and Outputs.

**Policy to "Privacy policy commitments".** The skill extracts the data categories, purposes, retention commitments, named third-party disclosures and user rights. A later policy change means re-running setup or editing those entries.

**DPA template to "DPA playbook".** Customer DPAs, where the company is processor, are recorded as "Our standard / Fallback / Never". Vendor DPAs, where it is controller, use "We require / Acceptable / Never accept". The processor table has rows for audit rights, breach notification, subprocessor changes, data location, deletion on termination and liability for data, with placeholder "Never" examples such as uncapped liability, immediate deletion and on-site audits without notice. The playbook also notes deltas between the DPA template and the team's stated positions. The skill's own illustration of a delta is the question "you said 72-hour breach notification but your template says 'without undue delay' — which is the real position?" A final entry, "The one thing", names the term that is an automatic no.

**Reference PIA to "PIA house style".** The format and template structure come from the seed PIA. Recorded beside them are the trigger for a PIA (new data collection or a new vendor, for example), the typical depth, and who signs off.